A gardening-advice service charges its users in credits, and the credit formula came from measuring how many tokens typical questions used on Claude Sonnet 4.6. The developer plans to reuse that formula for a premium tier on Claude Opus 4.8.

The old measurements would run low. A tokenizer splits text into the tokens that are billed, and these two models use different ones. Claude 4.7 and later models, along with Claude Mythos Preview, use a newer tokenizer that contributes to their improved performance on a wide range of tasks. It produces approximately 30% more tokens for the same text. Claude Sonnet 4.6 and earlier models use the previous tokenizer.

A question measured at 1,000 tokens on Claude Sonnet 4.6 would be roughly 1,300 on Claude Opus 4.8. The exact increase depends on content and workload shape, so the formula is best rebuilt from the service's own questions.